**Our AI pilot went well and leadership is pleased, but I've watched plenty of pilots end right there. What does Anthropic recommend doing after one works?**

Anthropic's answer is the third and final step of the approach in its Enterprise AI Transformation Guide, called "Scale impact." In that step, successful pilots scale across the business, and the guide names two means of doing it: structured rollout programs and centers of excellence. The step applies to pilots that succeeded, and it assumes the two earlier steps have come first. Those are "Lay the foundation," covering strategy development, stakeholder alignment and governance, and "Launch a pilot," where carefully selected pilots demonstrate value quickly while building expertise.